An engineer adapting a lesson-tiering workflow for a school network needs to know what happens to finished files when a teacher requests a small edit. Is everything rebuilt, or just the affected piece?

In Anthropic's k12-lesson-differentiation skill, from the anthropics/k12-teacher-skills repository, it depends on the output path. Claude first edits `differentiation.json`, the common baseline for the teacher plan and three tier documents, and fixes any sentences that still reflect the old content. It then carries the change into the documents the way that path's file says. For Docs and canvas, only the parts and pages whose content changed are updated. For Word, the documents are re-rendered. The path's file is the one Claude chose when first building the set: `rendering/claude-artifact.md` if Design was in the artifact tool's type list, and otherwise `rendering/docx.md`.